**Do I have to hand-write files to make a custom subagent in Claude Code? And where do they live?**

Writing them by hand is optional. Claude Code gives you two routes for both creating and editing custom subagents. You can ask Claude to do it for you, or you can edit the files directly in either of these directories:

```
.claude/agents/
~/.claude/agents/
```

Subagents are workers that handle a side task in their own context within a session and report a summary back. A custom subagent is one you define as a reusable specialist, with control over which tools it can use. Later changes work the same way as creation: ask Claude, or open the files in those directories and edit them.